A package version that your CI refused can still get installed afterward. When a dependency scanner or another package-blocking tool fails a check on a listed bot's pull request, that failure can start Claude's PR Steward. To reproduce the failure, PR Steward checks out the branch and can run installs, builds, and tests, which executes the new dependency's code in the place where PR Steward runs. Weigh this before listing a bot such as `renovate[bot]` or `dependabot[bot]` for PR Steward.